# Worked Example: Enforcing Brand Voice on a LinkedIn Post

Tribe AI's Brand Voice plugin for Claude Cowork includes a skill called brand-voice-enforcement, whose before/after examples rewrite generic content for a fictional B2B SaaS company. The numbers and product names are illustrative; in real enforcement they are replaced with data from the user's own guidelines and context.

The generic LinkedIn post reads:

```
Excited to announce our new feature! We've been working hard on this
and we think it's going to change the way sales teams work. Check out
the link below to learn more! #sales #AI #innovation
```

The enforced version reads:

```
The average sales rep spends 4.2 hours/day on tasks that don't close deals.

We analyzed 50,000 sales activities across 200 teams and found the pattern:
top performers aren't working harder — they're responding faster.

Today we're launching Signal Score: real-time prioritization that tells
your reps exactly which deal to work next, and why.

Early results from beta: 23% fewer lost deals from delayed follow-up.

Link in comments.
```

Four voice attributes explain the rewrite. Data-driven accounts for the first line, a statistic where "excited to announce" used to be. Confident shows in the specific research cited, 50,000 activities across 200 teams. Innovative means the post says what is new without hype. NOT hype-driven removes "change the way sales teams work" and puts measurable outcomes in its place.

Three tone settings shape the delivery. Formality is LOW-MEDIUM, casual enough for LinkedIn yet professional enough for B2B. Energy is HIGH, carried by short sentences and the bold opening statistic. Technical depth is LOW, so the post stays on outcomes and any reader can follow it.

The last check is vocabulary. This fictional company's example treats "revolutionary" and "game-changing" as prohibited terms, and the rewritten post uses neither word.